**One of our biggest end customers keeps asking whether ZDR is active for their Claude traffic on Amazon Bedrock. Our test requests all passed, so may I say yes?**

Hold off for now. Passing tests show that your AWS account can use those models with zero data retention (ZDR), but they aren't the point at which you can tell a customer that ZDR applies.

Two things come first. Your Anthropic account team has to confirm that ZDR is on, so ask them for that. Then the eligible end customers' traffic has to move to the AWS account you set up for ZDR, with each customer's user profile ID in the request body. Until both have happened, don't tell this customer, or any other, that ZDR applies. The customer also has to be one you checked and marked as eligible.